Every lookup in a car-parts counter assistant sends Claude the same bundle: tool definitions for checking stock and fitment, followed by a system prompt split into store policy and catalog notes. The Go developer assumes the tools and the instructions each need their own reuse setting.

One marker covers both. Prompt caching on the Claude API is switched on with a `CacheControl` value attached to a block. In the Claude Go SDK, the `System` field of `MessageNewParams` is a slice, `[]anthropic.TextBlockParam`, and putting `CacheControl` on the last block of that slice caches the tools and the system prompt together.

```go
System: []anthropic.TextBlockParam{
    {Text: storePolicy},
    {
        Text:         catalogNotes,
        CacheControl: anthropic.NewCacheControlEphemeralParam(),
    },
},
```

Here the marker sits on `catalogNotes` because that block comes last. If the developer later appends a third block, the marker moves to the new final element.